**Q: I'm early in a project and don't care about polish yet. What's the quickest way to explore lots of directions in Claude Design?**

Ask for wireframes, which are rough layouts that show structure without finished visuals. Nate Parrott, a product designer at Anthropic, recommends wireframing first in Claude Design when fidelity doesn't matter. In his July 24, 2026 article he gives two reasons. Asking for wireframes is much faster, and it keeps Claude focused on the higher-level structure of a design instead of the visuals. He calls this a great way to try many different ideas quickly. Wireframing early ideas is also part of the everyday design work he says he does in Claude Design himself.